Some cost charts that Anthropic publishes for Claude Platform do not show what was actually invoiced. They take the tokens counted for every request and price them at the stated per-token rates to reach a dollar figure. In the guide on balancing cost and intelligence, a reader can spot these calculated charts by their label, which reads "notional USD."